**Since this morning nobody in our org can sign in to Claude Code with Console billing. An admin tidied up workspaces yesterday. Related?**

Check whether the cleanup included the workspace named **Claude Code**. Anthropic creates it automatically when a member first signs in to Claude Code with a Claude Console account, and sign-in through Console billing depends on it. Once it's archived, members of the organization can no longer sign in to Claude Code that way, and this hits the whole organization rather than a few users.

Archiving a workspace can't be undone, so there is no restore step. Anyone cleaning up workspaces should leave the Claude Code workspace alone while people still use Claude Code through Console billing.